# Which request lists telemetry destinations on your platform?

The beta List Telemetry Destinations call returns a Claude organization's OpenTelemetry export destinations. Its path always ends in `/v1/organizations/telemetry_destinations` and its method is GET, but the host and the credentials depend on where you use Claude.

**If you call the Claude API directly,** send your API key as a bearer token to `api.anthropic.com`:

```bash
curl https://api.anthropic.com/v1/organizations/telemetry_destinations \
    -H 'anthropic-version: 2026-10-21' \
    -H "Authorization: Bearer $ANTHROPIC_API_KEY"
```

**If you use Claude Platform on AWS,** the host includes your AWS region, curl signs the request with SigV4 (AWS's request signing) using your AWS credentials, and an `anthropic-workspace-id` header goes along:

```bash
curl https://aws-external-anthropic.$AWS_REGION.api.aws/v1/organizations/telemetry_destinations \
    -H 'anthropic-version: 2026-10-21' \
    --aws-sigv4 "aws:amz:$AWS_REGION:aws-external-anthropic" \
    --user "$AWS_ACCESS_KEY_ID:$AWS_SECRET_ACCESS_KEY" \
    -H "x-amz-security-token: $AWS_SESSION_TOKEN" \
    -H "anthropic-workspace-id: $ANTHROPIC_AWS_WORKSPACE_ID"
```

**If you use Google Cloud (Anthropic managed),** the URL contains your project, and the bearer token is an access token printed by gcloud:

```bash
curl https://claude.googleapis.com/v1/projects/$ANTHROPIC_GOOGLE_CLOUD_PROJECT/locations/global/claudeOrganization/invoke/v1/organizations/telemetry_destinations \
    -H 'anthropic-version: 2026-10-21' \
    -H "Authorization: Bearer $(gcloud auth application-default print-access-token)"
```

| Platform | Host | Credential |
|---|---|---|
| Claude API | `api.anthropic.com` | `$ANTHROPIC_API_KEY` |
| Claude Platform on AWS | `aws-external-anthropic.$AWS_REGION.api.aws` | AWS keys and session token, SigV4 |
| Google Cloud, Anthropic managed | `claude.googleapis.com` | gcloud access token |

All three requests set `anthropic-version` to `2026-10-21`. For this endpoint that header is an optional string. The endpoint's other header, `anthropic-beta`, takes an array of AnthropicBeta values and is optional too, and none of the three requests sends it.